**Q: I thought we could join the Cyber Verification Program with zero data retention. Is that possible?**

Only in one specific case. Anthropic requires data retention for everyone enrolled in the Cyber Verification Program (CVP) so that it can help monitor and mitigate cyber misuse. The exception is for an organization that had a data retention exemption for Claude Fable or Claude Mythos models made available to it before December 15, 2026. Such an organization can use CVP with legacy zero data retention (ZDR) for internal use, meaning security work on its own code, products, and infrastructure. Your Anthropic account team can give you more information.